**Swapping Claude Sonnet 5.6 for Claude Fable 5.2 in one pipeline stage**

*I'd like to try Claude Fable 5.2 for a single step of a pipeline that otherwise runs on Sonnet 5.6. What should I expect to be different?*

Expect four times the base price: Claude Fable 5.2 charges $8 per million input tokens and $40 per million output tokens, where Claude Sonnet 5.6 charges $2 and $10. Its comparative latency is Moderate instead of Fast, and its reliable knowledge cutoff is June 2026 instead of October 2026.

Adaptive thinking is always on for both, but the default depth differs. The effort parameter, which steers how much the model thinks, defaults to `high` for Fable 5.2 on the Claude API. Claude Sonnet 5.6, Claude Opus 5.6 and Claude Haiku 5.5 all default to `medium`.